**Q: If `crm-autopilot` needs to clarify an outdated note in Salesforce, it just updates the existing task, right?**

No, it does not edit the existing record. For the notes check on Salesforce, the deal cleanup checklist of `crm-autopilot`, a skill in Anthropic's small-business plugin, reads the `Task` and `Event` records logged against the opportunity. When the current state of the deal needs clarifying, the checklist has Claude add the clarifying note as a new `Task` with `Status` = Completed. It is never an edit, so the earlier `Task` and `Event` records stay as they were written.